**A Claude Tag Bundle already has a credential for my hosts and paths, and mine should take its place. Delete and recreate?**

Only if the types differ. After a `credential_already_exists` error from the Claude Tag API (beta, Claude Enterprise organizations only), read the credential whose ID is in `error.details.credential_id`, because it might hold someone else's unrecoverable secret. Then compare its type with yours.

With matching types, update the existing credential using your secret and settings, and pass `null` for every optional field that you don't use. If the error came while you were updating a different credential, that other one can then be deleted.

With different types, delete the existing credential and resend your request. The deletion is permanent, and the resent request might still fail for another reason.